Tax season brings a rush to a bookkeeping assistant built on the Claude API. In quiet months its fallback setup passed declined requests to another model without trouble. Now some refusals reach users, and the developer wants to tell "every model said no" apart from "the backup never got a chance."

The refusal response can answer that. When the fallback model couldn't run because it was rate limited or overloaded, `stop_details.recommended_model` names a model. The assistant should inspect that field whenever `stop_reason` is `refusal`. By contrast, when every model declined, the response is the last model's refusal and `model` names it.

Rate limits and overload are not the only situations where no fallback runs; other cases exist. After identifying the cause, the developer can retry on another model from the app's code, as long as the refusal category allows it.